An interaction designer working on a sporting-goods chat wants product components to fill in more gradually as they stream, and wants a short line of text that tells the shopper what the assistant is doing during a lookup.

Anthropic's commerce-agents repository covers both in `shopping_agent_runtime`. While a component's call is still streaming, the runtime sends `ui_partial` frames that carry that component. The setting `eager_partial_frames` switches those frames from being sent on structural changes to being sent on every visible change.

For the activity text, a tool call's `status` line goes out as the `label` of the `tool_call` event. The designer asks the developers to turn on `eager_partial_frames`, redraw the component on each `ui_partial` frame, and display the `label` whenever a `tool_call` event carries one.